**Spotted a source identity called `anthropic-efs-transcripts-check`. Can that one touch real transcripts?**

Its write, list and delete statements cover only `transcripts/test-setup/*`. The identity appears in the transcripts role's policy in the Amazon S3 Terraform setup file for a customer-held bucket with Enterprise Frontier Safeguards (EFS) on Claude Platform, where it handles the setup probe, the test object that the setup check writes.

| Statement | Action |
|---|---|
| `SetupCheckWritesItsProbe` | `s3:PutObject` |
| `SetupCheckListsItsProbe` | `s3:ListBucketVersions` |
| `SetupCheckRemovesItsProbe` | `s3:DeleteObject`, `s3:DeleteObjectVersion` |

The probe write follows the same encryption rules as a transcript write. It must request SSE-KMS (`aws:kms`), name the bucket's key by its ARN, and carry `If-None-Match`. Objects elsewhere under `transcripts/` fall outside all three statements.